Someone looking for Zoom's documentation on Virtual Agent for the web can find four core pages beneath `https://developers.zoom.us/docs/virtual-agent/web/`. The getting-started page is at `get-started/`, chat embedding is covered at `chat/`, campaign controls are at `campaigns/`, and the SDK reference is at `reference/`. These links are collected in the web reference map, the file `partner-built/zoom-plugin/skills/virtual-agent/web/references/web-reference-map.md` in the partner-built Zoom plugin for Claude, which is kept in Anthropic's knowledge-work-plugins repository on GitHub.